Wen maintains equipment manuals for a factory. One manual is too big to handle comfortably, and he wants it broken into ten-page pieces, with the last piece holding whatever is left.

Under memory management, the pdf skill reference of the research agent in Anthropic's claude-agent-sdk-demos repository shows a function that processes a PDF in chunks:

```python
def process_large_pdf(pdf_path, chunk_size=10):
    reader = PdfReader(pdf_path)
    total_pages = len(reader.pages)

    for start_idx in range(0, total_pages, chunk_size):
        end_idx = min(start_idx + chunk_size, total_pages)
        writer = PdfWriter()

        for i in range(start_idx, end_idx):
            writer.add_page(reader.pages[i])

        with open(f"chunk_{start_idx//chunk_size}.pdf", "wb") as output:
            writer.write(output)
```

`PdfReader` opens the file, and `range(0, total_pages, chunk_size)` steps through the starting pages. The `min(start_idx + chunk_size, total_pages)` cap keeps the final chunk from running past the end. Each chunk gets a new `PdfWriter`, receives its pages through `writer.add_page(reader.pages[i])`, and is written as a separate file, beginning with `chunk_0.pdf`.